**`client.beta.organization.claude_tag.slack_channels.delete()` (Python)**

This Python SDK method takes a Slack channel's `slch_` ID and removes the channel from Claude Tag, an action that can't be reversed. It belongs to the beta Claude Tag API, which only Claude Enterprise organizations can use, and the sample needs the Enterprise Admin API key in `ANTHROPIC_API_KEY`. The returned object carries `slack_channel_id`.

```python
client = anthropic.Anthropic()

deleted = client.beta.organization.claude_tag.slack_channels.delete(
    "slch_011CZkZmRt4vNq8sHbYw2KdX"
)

print(deleted.slack_channel_id)
```